Customer sentiment, a view in the growth-pulse skill of Anthropic's small-business plugin, includes two default review measures. The average review score over the trailing 90 days is green at 4.3 or higher, yellow at 3.8 to 4.3, and red below 3.8. The review score trend is green when flat or improving, yellow when down up to 0.3, and red when down more than 0.3. Owners should tune these defaults to their actual targets.